Near the end of setup, a transfer student can't remember which questions she answered fully and which she passed over while thinking. The cold-start-interview skill of the law-student plugin, in Anthropic's claude-for-legal repository, builds in a check for this. Before writing the practice profile (the configuration file that the plugin's commands read), Claude is told to review the interview and list every question that was skipped or answered with a placeholder. The prescribed wording is: "Before I write your practice profile, here's what's still open: [list]. Want to fill any of these now, or leave them as placeholders?" Claude then waits for her reply.

The skill forbids writing a profile with silent gaps. Each placeholder is meant to reflect a deliberate choice by the student to skip, rather than a question that scrolled past because she paused to think.